An IT procurement manager is filling in a comparison sheet and needs a short answer to one question: what did Anthropic's plan for large organizations actually include when it launched?

At its announcement on September 10, 2024, the Claude Enterprise plan offered four things he could list. The first was an expanded 500K context window, so Claude could take in more material at once. The second was more usage capacity. The third was a native GitHub integration that let teams work on entire codebases with Claude. The fourth was a set of enterprise-grade security features, such as single sign-on (SSO), role-based permissions and admin tooling, which Anthropic said help protect a customer's data and team.